A developer who runs a fantasy-football advice bot on Claude Managed Agents wants Claude to reorganize the bot's cluttered memory, and she has been guessing the price by counting words in old transcripts.

The feature for that job is dreams, in research preview on the Claude API. A dream is an asynchronous job that reads a memory store plus past session transcripts and writes a new, reorganized store. It is billed at standard API token rates for the model selected when the dream is created, so a dream created with `claude-opus-5-6` is charged at Claude Opus 5.6 rates.

Word counting is unnecessary, because the dream's `usage` field (`Usage` in C# and Go) reports the exact totals. With the Python SDK:

```python
dream = client.beta.dreams.retrieve(dream.id)
print(dream.usage.input_tokens)
```

`usage` updates while the dream is `running`, and may keep updating for a few seconds after a cancellation.